An available identity provider changes how a Claude API workload should leave its legacy workspace key behind. In that situation the team does not need to issue another long-lived secret at all. The method Claude Platform points such workloads to is Workload Identity Federation. Different rules apply elsewhere: code on a developer's own computer moves to CLI sign-in, and remaining code moves to a personal or service account key.